**Checking how often Claude members must sign in again**

An organization can force its members to sign in again after a fixed period, using the admin setting "Shortened session length". To read the period actually in force, call `GET /v1/compliance/organizations/{organization_id}/settings` in the Claude Compliance API and look through the `settings` array. The period is expressed as a whole number of seconds, not minutes or hours, and the entry that carries it is the integer setting `account_session_duration_seconds`.